You repair a customer-managed encryption key, send a Claude Messages API request in a workspace that uses it, and still get an error. That can go on for a few minutes after a fix. The error name tells you what Anthropic ran into. When your key management service is out of Anthropic's reach, the error is `cmek_key_unreachable`. When the service is refusing Anthropic, you see `cmek_key_disabled` or `cmek_key_network_blocked`.